**Q: I want per-customer usage numbers, including for the calls we pay for ourselves. Does Claude's Linked billing only track the ones charged to the customer?**

It tracks both. Usage attribution in Linked billing (beta) comes from the `anthropic-user-profile-id` header: a Claude API request counts in the usage of the user profile named there, whether the customer or you, the operator, pays. Who pays is a separate per-request choice. Send every request for a customer as your operator service account, with that customer's profile ID. The SDK fills in the header from its user profile parameter, which in Python is `user_profile_id`. This call has no `billing_policy`, so you pay. An organization that Anthropic has limited to billing customers would have it refused.

```python
client = anthropic.Anthropic()

message = client.messages.create(
    model="claude-opus-5-6",
    max_tokens=1024,
    messages=[{"role": "user", "content": "Hello, Claude"}],
    user_profile_id="uprof_01HV9Z",
)
```